`issuer` takes a new value under split metadata, the Claude Enterprise method that writes MCP tunnel hostnames into OAuth metadata documents: it becomes the tunnel hostname of the authorization server's route. Check every other application that validates it. If the authorization server puts `issuer` in its tokens, have the MCP server accept both the old and the new value. Any `iss` value (RFC 9207) in the redirect after sign-in must match the new `issuer` exactly, or Claude refuses the sign-in.